An event-ticketing company earns money from the Claude API in two ways. Concertgoers use a help chat inside its app to sort out seat changes, and a side business resells API access to outside developers through a gateway. The CTO wants Anthropic to distinguish the people behind this traffic and asks whether one mechanism covers both products.

It does: user profiles. A support chatbot that an app's users talk to and resold API access, such as through a gateway, are both typical cases. In each, customers use Claude through the company's product or platform, which makes them end customers whose requests arrive under the company's organization. The team creates a user profile for each concertgoer and each outside developer, then sends the matching ID on every request made for them. A restriction or ban can then apply to one profile.